"Get the Claude API token" is a step of the Claude Security GitHub Action, and when it fails, the reason can be read in the Claude Console's Authentication events tab. No entry after a 401 usually means a wrong rule ID, while `match_subject_prefix` means a wrong subject pattern. On Microsoft Foundry, the error `AADSTS70025` at `azure/login` means the application has no federated credential. That step's log prints the subject that it sent.